**Q: Citations in the Claude API: do I need a special model?**

No special model is needed. Citations, the Claude API feature that lets Claude point to the passages of your documents that support its answer, is supported on all current Claude models. The citations documentation keeps the list of supported models if you want to confirm a particular one. For a concrete starting point, the Claude Cookbook's Citations notebook runs its Python examples on `claude-sonnet-5-5`, set up like this:

```python
import os
import anthropic

client = anthropic.Anthropic(api_key=os.environ.get("ANTHROPIC_API_KEY"))
MODEL = "claude-sonnet-5-5"
```

That model is the notebook's choice, and the feature isn't limited to it.